Lessons on Claude Code and Computer Use share one part of a Claude Academy course. Claude Code is shown in action first, followed by enhancements with MCP (Model Context Protocol) servers, parallelizing Claude Code and automated debugging. Computer Use then gets two lessons, the second on how it works, and a lesson on the qualities of agents comes last. In "Claude with Amazon Bedrock", this part is titled "Agents".